# How to start a self-hosted worker for managed-agents sessions in TypeScript

These steps use the beta `EnvironmentWorker` of the Anthropic TypeScript SDK on Node.

**1. Prepare an isolation boundary.** The standard agent toolset executes shell and file operations directly on the host. Run it inside a container or another isolation boundary that you control.

**2. Import the tools.** `betaAgentToolset20260401(ctx)` comes from `@anthropic-ai/sdk/tools/agent-toolset/node`, a Node-only module. It returns the `agent_toolset_20260401` set of `bash`, `read`, `write`, `edit`, `glob` and `grep` as `BetaRunnableTool` objects, the shape that `client.beta.messages.toolRunner` also accepts.

**3. Adjust the list.** The return value is an ordinary array. Drop a tool with `betaAgentToolset20260401(ctx).filter((t) => t.name !== 'grep')`, or spread the array and append any `BetaRunnableTool`. The module also exports each factory separately: `betaBashTool`, `betaReadTool`, `betaWriteTool`, `betaEditTool`, `betaGlobTool` and `betaGrepTool`.

**4. Create the worker and run it.** The `tools` option below is a factory that gets called with the context of each session.

```ts
import Anthropic from '@anthropic-ai/sdk';
import { betaAgentToolset20260401 } from '@anthropic-ai/sdk/tools/agent-toolset/node';

const client = new Anthropic();

await client.beta.environments.work
  .worker({
    environmentId: process.env.ANTHROPIC_ENVIRONMENT_ID!,
    environmentKey: process.env.ANTHROPIC_ENVIRONMENT_KEY!,
    workdir: '/workspace',
    tools: (ctx) => [...betaAgentToolset20260401(ctx), myCustomTool],
  })
  .run(AbortSignal.timeout(60 * 60_000));
```

Once running, the worker polls the environment for work. For each session it receives, it sets up the workdir and skills, executes your tools, and keeps the work item alive until the session finishes. The `EnvironmentWorker` is also exported from `@anthropic-ai/sdk/helpers/beta/environments`.